For months, Jonas had automated help on his GitHub pull requests only when somebody asked for it. Yesterday he opened his settings to narrow down which jobs it takes on. Today it showed up uninvited on a new pull request, and he suspects a bug.

This is how PR Steward, the Claude Code agent for pull requests, behaves after a switch to **Customize**. That option, found under **PR Steward** in **Settings > Code** on claude.ai, lets a person choose what PR Steward works on. It also changes when PR Steward starts, because under **Customize** it follows each repository's own setting.

Jonas previously had **Only when tagged** selected. Anyone who moves to **Customize** from **Only when tagged** or from **Off** can find that PR Steward starts by itself. If Jonas wants starts on request only, he selects **Only when tagged** or **Off** again.